Several glob patterns can be given to a single Claude Code rule or skill by writing them as a YAML list in the file's frontmatter. Support for the list form was added on March 26, 2026 in Claude Code 2.1.84, and it covered both rules and skills. The frontmatter key that takes the list is `paths:`.